**My teammate says `Bash(ls*)` and `Bash(ls *)` aren't the same rule in Claude Code. I thought whitespace was just style. Who's right?**

Your teammate is. Claude Code treats the space before a trailing `*` as part of the Bash rule.

`Bash(ls *)` requires a space after `ls`. It matches `ls -la`, and it matches bare `ls` as well, but `lsof` doesn't match.

`Bash(ls*)` has no space, so the wildcard can continue the word itself. It matches `ls -la` and also `lsof`, a different program whose name happens to begin with the same two letters.

When you mean "the `ls` command with any arguments", include the space and write `Bash(ls *)`.